**Building a mock server for bad requests**

A developer at a seed-catalogue company wants offline tests for a logout tool and needs to know which rejections to fake. The tool calls the Admin API member sign-out over plain HTTP: `POST /v1/organizations/users/{user_id}/sign_out`, in beta for Claude Enterprise.

Four situations produce a 400:

1. The member is the primary owner; the error code is `cannot_sign_out_primary_owner`.
2. The endpoint isn't available to the organization; the code is `organization_not_enrolled_in_beta`.
3. The request omits the `anthropic-beta` value, and the message names it. The required header is `anthropic-beta: admin-user-sign-out-2026-10-08`.
4. The `id` in the path doesn't start with `user_`.

A fifth fixture needs a different status. An ID such as `user_01AbCdEfGhIjKlMnOpQrSt` that matches no member of the organization returns 404. Where a code exists, the mock puts it in `error.details.error_code`.